After a Flutter app has filled in its settings for a Zoom Video SDK session, one awaited call does the joining. The Zoom plugin's Session Join Pattern example, from anthropics/knowledge-work-plugins, stores those settings as a `JoinSessionConfig` object in a variable named `joinConfig`. It then hands that variable to `zoom.joinSession` on the final line.

```dart
final joinConfig = JoinSessionConfig(
  sessionName: 'my-session',
  token: '<VIDEO_SDK_JWT>',
  userName: 'Mobile User',
  audioOptions: {'connect': true, 'mute': true},
  videoOptions: {'localVideoOn': true},
);
await zoom.joinSession(joinConfig);
```